**Q: I run my own remote MCP server and it really does need my `NPM_TOKEN`. Claude Code sends it blank. How do I pass it on purpose?**

Copy the value into an environment variable with a name of your own, then reference the new name. Claude Code reads covered credential names, including `NPM_TOKEN` and `ANTHROPIC_API_KEY`, as empty in a remote server's `url` and `headers`, while names outside that set expand as written. If you copy the token into `API_KEY`, the header in `.mcp.json` looks like this:

```json
"headers": {
  "Authorization": "Bearer ${API_KEY}"
}
```

A `:-default` fallback on the original name is no workaround, since Claude Code ignores fallbacks on covered names.